An Instagram feed post calls for a square 1080×1080 image, while an Instagram story or Reels cover takes 1080×1920. A Facebook feed image is 1200×630, and an email header is the smallest at 600×200. Each is exported from Canva as a PNG. These sizes are the per-channel format guidance in the Canva API reference of canva-creator, a skill in Anthropic's small-business plugin.